**I messaged our Owner the connector URL for the MCP tunnel, and she replied that it isn't enough. What's missing?**

The URL is one of three items that the engineer supplies before an Owner can add a tunneled MCP server as a custom connector in Claude Enterprise. She also needs to know which authentication settings to choose, because the dialog in claude.ai asks for them alongside the URL and name. If there's an OAuth client ID, send that too.

A complete handoff for one server contains:

- The connector URL, such as `https://docs.abc123.tunnel.anthropic.com/mcp`
- The authentication settings to choose
- Any OAuth client ID

Each MCP server gets its own connector, so prepare this set for every server that doesn't have one yet.